**Code review: resolving a spend limit increase request**

The function below uses the Python SDK and the Spend Limits API to resolve a Claude Enterprise member's request for a higher spend limit. The API is for Claude Enterprise organizations only and takes an Enterprise Admin API key.

```python
client = anthropic.Anthropic()
requests = client.beta.organization.spend_limits.increase_requests

def resolve(request_id, grant):
    if grant:
        return requests.approve(request_id, amount="750", suppress_notification=True)
    return requests.deny(request_id, suppress_notification=True)
```

**The amount is wrong.** The pull request says approvals grant $750.00, but `amount` is in minor units of the billing currency. In USD, `"750"` is $7.50. The corrected call is:

```python
requests.approve("slir_01AbCdEfGhIjKlMnOpQrSt", amount="75000", suppress_notification=True)
```

**Confirm who tells the member.** Both branches pass `suppress_notification=True`, which stops the email Anthropic otherwise sends on approval or denial. That suits a system that sends its own notice. If this one does not, drop the argument.

**Check the key's scope.** The deny branch calls `POST /v1/organizations/spend_limit_increase_requests/{id}/deny`, and approve calls the matching `/approve` path. Each requires `write:spend_limits`, so a key with only `read:spend_limits` is insufficient.

**Separate the two outcomes of a repeated deny.** Denying a request that is already `denied` returns 200 with the existing resource, so retrying that branch is safe. Denying one that is already `approved` is rejected. The caller should surface that rejection as a conflicting decision and stop retrying.